**`ResultMessage.terminal_reason` for interrupted turns (Python Agent SDK)**

`terminal_reason` is an attribute of `ResultMessage` in the Python Agent SDK. When a turn has been interrupted with `ClaudeSDKClient.interrupt()`, its value is either `"aborted_streaming"` or `"aborted_tools"`. A program can read it while draining the interrupted task's messages through `receive_response()`, since that task's `ResultMessage` is still in the stream.

```python
from claude_agent_sdk import ResultMessage


async def stop_task_and_report(client):
    await client.interrupt()
    async for message in client.receive_response():
        if isinstance(message, ResultMessage):
            print(f"Interrupted task: terminal_reason={message.terminal_reason!r}")
```